When prompt cache hits on Claude Platform fall unexpectedly, a developer needs to find the point at which two requests stopped matching. Anthropic, which recommends watching the hit rate carefully, offers two aids for this. The exact place where two requests diverged is reported by the cache diagnostics API. Prompt cache diagnostics, along with the reasons that misses occurred, are available in Claude Console.